**I assumed Delight.ai calls the Anthropic API and keeps Amazon Bedrock only as a backup. Is that how it's set up?**

Not quite. Delight.ai runs Claude on Amazon Bedrock and on the direct Anthropic API as peer routes, according to Clara Park, a software engineer on Sendbird's AI/ML team. An internal proxy picks between them for each request, based on real-time latency, error rates, and capacity. Whichever path is responding faster and cleaner gets the request.

Park said rate limit errors are critical for Delight.ai. Customers buy an AI agent specifically because they want 24/7 support, so in her words "any gap there is a product failure."